The support/field workforce app is the fourth React Native Meeting SDK scenario in the partner-built Zoom plugin, a Claude plugin for Zoom integrations kept in Anthropic's knowledge-work-plugins GitHub repository. Its users are agents who join support calls from the app. Share and chat controls are optional in this scenario, so agents may use them during a call but the pattern does not depend on them.